A hobbyist building a bread-baking coach likes how Claude Haiku 5.5 responds in the Claude phone app. Curious about the standing instructions behind that, he keeps asking the chat to recite them and pieces together fragments from forum posts.

There is no need to guess. Those standing instructions are called a system prompt, and the one that Claude Haiku 5.5 uses on claude.ai and in the Claude apps is published in the Claude Platform release notes, in the system prompts area:

https://platform.claude.com/docs/en/release-notes/system-prompts/claude-haiku-5-5

The published text is specific to this model and to those surfaces, claude.ai and the Claude apps. He can read it as a reference while writing instructions for his own project on `claude-haiku-5-5`. For prompting patterns and behavioral differences particular to the model, Claude Platform has a separate guide, Prompting Claude Haiku 5.5.